**Q: Claude Tag API, `repository_writable`. Meaning?**

It is an HTTP 400 error in the beta Claude Tag API that concerns the repository access a Bundle grants. You get it when an entry added to `read_only_repositories` names a repository that the Bundle grants write access to, and the same request leaves the `repositories` list out. Both parts have to be true: the added read-only entry points at a writable repository, and `repositories` is absent from the request.

To see which entries caused it, read the error's details. They have the type `BetaRepositoryWritableErrorDetails`, and their `repositories` array lists each such entry as sent and in the order sent.